Calling `$client->beta->agents->archive($agent->id)` in PHP SDK 1.0.0+ archives the Claude Managed Agents agent with that ID. The return value is the archived agent. Its `archivedAt` property holds the archive time, which prints as text after a call to `->format(DateTimeInterface::ATOM)`.

```php
$archived = $client->beta->agents->archive($agent->id);
echo "Archived at: {$archived->archivedAt->format(DateTimeInterface::ATOM)}\n";
```